An experienced hunch about why a machine failed is worth stating even when nothing can be cited for it, as long as the technician can tell that none of the five evidence sources produced it. For that reason an uncited candidate cause stays in the diagnosis, carries the label of a guess, and is flagged as reasoning, not evidence. This handling is part of the citation rule followed by breakdown-diagnosis, a skill in Anthropic's Claude for Manufacturing plugin.